# Decision guide: which connector path fits your OAuth authorization server?

MCP servers behind a Claude Enterprise MCP tunnel must require OAuth, and each is reached through a custom connector that an Owner adds in claude.ai. How the connector gets set up depends on the OAuth authorization server, the service that signs members in.

**First question: is the authorization server inside your network, or does its source-IP allowlist block Anthropic?** If neither holds, use the standard steps. If either holds, match your situation to a row.

| Authorization server's situation | What to do |
| --- | --- |
| It has no route on the tunnel | Set up OAuth sign-in in place of the standard steps |
| It has a route and no split metadata | Set the Tunnel OAuth configuration in place of the standard steps |
| It has a route and split metadata | Check the MCP server's metadata document, then use the standard steps |

The third row needs one inspection. Open the MCP server's `/.well-known/oauth-protected-resource` document and read `authorization_servers`. The hostname of the authorization server's route has to be listed there, or sign-in can fail. If the hostname is present, continue. If it is absent, edit the document to include it.

**The standard steps.** As the engineer, you supply the connector URL, the authentication settings to select, and any OAuth client ID. The Owner then goes to **Organization settings > Connectors**, clicks **Add** or **Add connector**, and selects the custom connector option, with type **Web** when a type is requested. After entering the URL, name and authentication settings, the Owner leaves **Tunnel OAuth configuration** off and clicks **Add**.